In the SAP HANA CLI plugin for Claude Code, schema exploration and object inspection are two separate capability categories. Schema exploration lists what an SAP HANA database contains: tables, views, procedures, functions and schemas. Object inspection examines details of those objects, namely columns, view definitions and procedure parameters. Both belong to the eight categories named in the plugin's Claude marketplace listing.